Brand guidelines generated earlier in a conversation take precedence over a saved guidelines file, because Claude checks the session first and ends the search at the first match. Only when the conversation holds none does Claude look for `.claude/brand-voice-guidelines.md` in the working folder the user selected, and that second step is passed over if there is no such folder. This lookup order comes from the enforce-voice command in the Brand Voice plugin that Tribe AI built for Claude Cowork.